Before planning a deployment in which you host the Claude Managed Agents server yourself, confirm that you have access, since the self-hosted form requires it. Check first whether a Claude Console organization that you belong to was already granted access, and if so, sign in and switch to it. When no such organization exists, the way to ask is to contact your Anthropic account team.